A computational biologist pooled samples processed on different days. Plotting each cell's total reads against its share of mitochondrial reads, he sees the points separate into layers, and a few cells score high on both axes.

The scverse QC guidelines in the single-cell-rna-qc skill of Anthropic's bio-research plugin cover this counts-vs-MT% plot, where MT% is the percentage of counts from mitochondrial genes. A negative correlation is expected, because dying cells have fewer counts. Vertical stratification may indicate batch effects, which is worth checking given his separate processing days. Cells with both high counts and high MT% are suspicious. He can also plot genes per cell against MT%. The guidelines say this looks similar to counts vs MT% but often has a weaker correlation, and that it is useful for identifying cells with gene detection issues.